**Questions developers ask about what fits in a Claude message batch (Java SDK)**

*What is gained by batching?*
The Message Batches API, reached at `POST /v1/messages/batches`, takes ordinary Messages API requests and runs them asynchronously. The price is half the standard rate.

*How large may one batch be?*
The ceiling is 100,000 requests or 256 MB. Both the request count and the total size deserve a check before submission.

*Do images, tools and caching still work?*
Yes. Most Messages API features carry over to batch requests, among them vision, tools and caching.

*Which settings are ruled out?*
A request inside a batch cannot set `stream`, `speed`, `fallbacks` or `max_tokens: 0`. Async tools are excluded too, which means the wait tool and `status` on a `tool_result`.

*My IDE autocompletes a method for one of those settings. Is it allowed after all?*
No. The restriction holds even where the Java builder exposes the method, so a method's presence on the builder says nothing about whether a batch permits the setting.

*Can I hand my `MessageCreateParams` object to a batch request?*
You cannot. `Request.Builder.params(...)` takes one type only, `BatchCreateParams.Request.Params`. Rebuilding the request is mostly mechanical, because that type's builder has the same `.model()`, `.maxTokens()`, `.addUserMessage()` and `.addTool()` methods:

```java
import com.anthropic.models.messages.batches.BatchCreateParams;

BatchCreateParams.Request.Params params = BatchCreateParams.Request.Params.builder()
    .model("claude-opus-5-6")
    .maxTokens(16000L)
    .addUserMessage("Write alt text ideas for a photo of a lighthouse")
    .build();

BatchCreateParams.Request request = BatchCreateParams.Request.builder()
    .customId("alt-text-7")
    .params(params)
    .build();
```

The string passed to `.customId(...)` is the label that later identifies this request's result.